**Q: What does the output of `/draft-offer` look like?**

The `/draft-offer` skill in Anthropic's HR plugin (`human-resources`, in the `anthropics/knowledge-work-plugins` repository) uses a Markdown template with one heading and five sections beneath it. Reduced to its headings, the template reads:

```markdown
## Offer Letter Draft: [Role] — [Level]

### Compensation Package
### Terms
### Benefits Summary
### Offer Letter Text
### Notes for Hiring Manager
```

The bracketed parts of the title stand for the position and its level. The letter addressed to the candidate sits in the fourth section, Offer Letter Text, and opens with "Dear [Candidate Name],". The final section is written for the hiring manager.